**Q: I always understood Claude Code to pick exactly one managed settings source. So why does `/status` show `(remote + file, merged)`?**

Your organization composes every managed source, which administrators turn on by setting `managedSourcesBehavior` to `"merge"`. When the value on the `Setting sources` line ends in `, merged`, Claude Code merged the listed sources into the policy. In your case those are server-managed settings (`remote`) and `managed-settings.json` (`file`). This display requires Claude Code v2.1.242 or later. One caveat when you audit the result: a lower-ranked source can still supply `env` variables without showing up in that list, so the list doesn't prove where every environment variable came from.